**Does opening a chat with Claude in Slack create a stored record?**

It does. The first time a Slack member opens a direct message with Claude, a short session runs to produce the welcome, which recommends channels drawn from what the member has recently done in public channels. Anthropic stores that session in the ordinary way. Messages exchanged afterward are kept as a session with a transcript, plus the notes Claude maintains for that conversation. Claude Tag uses one storage model here: direct messages are held exactly as channel threads are.